**`chat_cowork_unified_metrics.chat` under a project filter**

`chat_cowork_unified_metrics.chat` is a response field of List User Activity (`GET /v1/organizations/analytics/users`), the beta Claude API endpoint for Claude Enterprise organizations using a `read:analytics` key. With a `project_id` filter, it can replace `chat_metrics` as the place where project activity is counted. On any day a member sent a chat message in Chat and Cowork unified, all of that member's project activity for the day lands in `chat_cowork_unified_metrics.chat` instead of `chat_metrics`.